Priya runs a two-person studio that has built a small booking app and a companion API. Both are ready to go online, but she worries about strangers getting in, junk traffic piling up, and having no way to see why a call went wrong. She already works with Claude and wonders whether something she can add to it covers these concerns.

The ngrok plugin, listed in the Claude marketplace on claude.com, addresses that set of problems. Its listing sums up the purpose in one line: "Put your apps, APIs, agents and devices online securely: add login, block bad traffic, debug every request." Those three abilities match Priya's three worries. To get it, she opens the listing at claude.com/marketplace/plugins/ngrok-mcp and uses the "Add to Claude" link, which opens in a new tab.